# Design note: guest checks and cross-workspace channels in Claude Tag

Claude Tag lets people call Claude in Slack by mentioning `@Claude`. Before it replies, organization settings can require it to establish what kind of channel it is in. Several refusals come from that step.

**The guest check.** By default, an organization restricts Claude in channels that include Slack guest accounts. Under that restriction Claude checks each channel for guests before replying. If the check briefly fails, Claude declines that one reply and does not guess. The message is "Couldn't check this channel just now. Please try again in a moment." A second mention usually gets through. Repeated failures in one channel belong with the admin who manages the organization's Claude account.

**The guest restriction across workspaces.** In a Slack Enterprise Grid, one channel can span more than one workspace. Where guest access is restricted, the first thing you may see in such a channel is "This channel is shared across multiple workspaces, and Claude can't verify whether it includes guests, so Claude can't respond here."

**The admin switch.** An admin can turn Claude off for channels shared across Enterprise Grid workspaces. A mention there can then get "Claude is off in channels shared across your Slack workspaces" in place of an answer.

**The narrower setup when Claude does answer.** With Claude left on and every workspace belonging to the same Claude organization, Claude replies using the organization's default access and settings only. Anything set up for that specific channel, such as a repository or an instruction, doesn't apply. Claude's notice about this shows up in the thread from time to time.